**Two cautions for `admin_connector_request_resolved`**

`admin_connector_request_resolved`, the Activity Feed record of connector request decisions in Claude Enterprise, can mislead in two ways. First, it doesn't say whether a block on requests was set or removed: setting one logs `dismissed`, and removing one on its own logs `approved` with `resolved_count` `0`. Second, `mcp_server_id` identifies the directory connector the request was for, not a connector's `id` from the beta Connectors API. For decisions made in claude.ai, it can be an older identifier.